**Slack AI-Generated Recaps**

AI-Generated Recaps is a Slack capability enhanced by Claude models. It prioritizes important messages and unread mentions, and it provides a concise overview of priority discussions across channels. Anthropic's customer case study on Slack says that the capability streamlines work in this way, and it lists recaps alongside AI-Powered Search and Instant Summaries among Slack's AI features.